**`checkout` hooks and HTTPS clones behind the Agent Proxy**

A `checkout` hook prepares the repository on a Claude Code self-hosted runner. On a runner without Anthropic-managed git, the hook's own clone skips the self-hosted Agent Proxy (public beta), so the runner egress rule, which limits what runners can reach, blocks it. When no `checkout` hook prepares the repository, such a runner sends its HTTPS clones through the proxy without the machine's own git sign-in. A git host that needs a sign-in then requires a credential in a Claude Tag bundle, where allowed hosts and their credentials are set.